**A friend told me Anthropic pays a flat $35,000 for any jailbreak. True?**

No, $35,000 is the ceiling. Anthropic's Model Safety Bug Bounty Program pays up to $35,000 for each novel, universal jailbreak, where universal means the technique works across a wide range of prompts. The actual award follows a sliding scale, set by an internal grading rubric that assesses how detailed and accurate the model's responses are. "Any jailbreak" is also wrong. Anthropic is interested only in jailbreaks that reveal substantial amounts of harmful information, judged by its sole criteria and discretion, and the Program covers only biological jailbreaks of its Constitutional Classifiers. You also need to be an accepted participant on HackerOne to submit through the Program.